Ravi, a delivery driver, already pays for Claude through a subscription on his Android phone. His brother gave him Claude as a present earlier in the year, and Ravi keeps hunting through the phone app for a place to claim it.

The present is a Claude gift subscription, and recipients redeem those on the web at claude.ai/gift/redeem. Ravi has one more condition to meet first. Recipients with an active mobile subscription, on iOS or Android, need to wait until that mobile subscription ends before redeeming. Once his Android subscription has ended, he can open claude.ai/gift/redeem in a browser and redeem the gift. He should keep the deadline in mind while he waits, since previously purchased gifts expire 365 days after the purchase date.